On a `CodeExecutionToolResultBlock` in the Anthropic Go SDK, `Content.Stderr` and `Content.ReturnCode` match the fields of the same names on a `BashCodeExecutionToolResultBlock`. `Content.Stdout` is present too, with one exception: an encrypted result has no readable standard output. This block can carry Claude's code execution output when another tool in the request lists code execution in its `AllowedCallers`. Below, `b` is such a block.

```go
switch b.Content.Type {
case "code_execution_result":
    fmt.Println("stdout:", b.Content.Stdout, "exit:", b.Content.ReturnCode)
case "encrypted_code_execution_result":
    fmt.Println("exit:", b.Content.ReturnCode, "stderr:", b.Content.Stderr)
default:
    fmt.Println("error:", b.Content.ErrorCode)
}
```